A customer who asks for executive involvement, a high-value customer at risk, and a service level agreement (SLA) breach that is about to happen or already has are all commercial reasons to move a ticket out of normal support. A downed production system, a security concern, a threat to data integrity or a problem reaching multiple customers justifies the same move because of its impact. The first group makes up the Business triggers and the second the Impact triggers in the customer-escalation skill of Anthropic's customer-support plugin (anthropics/knowledge-work-plugins repository).